A bookkeeping assistant for small shops has two code paths: one asks Claude to condense the month's conversation at closing time, and another sends ordinary chat turns. The developer configured the first path carefully and is unsure what the second one needs once the condensed history is in use.

The condensing path uses on-demand compaction, a beta feature of the Messages API, and it requires the beta header `compact-2026-09-04`. The header accompanies the request that carries this parameter:

```json
"compaction": {"type": "summarize"}
```

Claude answers with a single `compaction` block, which holds the summary text and a signature. Every later request that includes this signed block must send `compact-2026-09-04` as well, so the ordinary chat path needs the header too. On Amazon Bedrock (bedrock-runtime), where the feature is reached through the InvokeModel API, the beta is sent in the request body.